Reading the answer from a fixed position in a Messages API response's `content` array is unreliable when adaptive thinking is active. With Claude Opus 5.6, for example, one response may open with a `thinking` block and put `text` after it, while another has no `thinking` block because the model judged thinking unnecessary. The dependable marker is each block's `type` field. In the Python SDK, where `response` is the result of `client.messages.create`:

```python
for block in response.content:
    if block.type == "text":
        print(block.text)
```